# Troubleshooting access problems on an MCP server connected to Claude

**Tools are being called by people outside the company, although all staff sign in to the Claude app.**
Signing in to the Claude app doesn't protect an MCP server at a public URL. A stranger who finds the address can call the tools from a script and bypass Claude. Add authentication to the server: an API key to block outsiders, or OAuth, where each person signs in with their own account, if you also need to know who the user is.

**An API key or OAuth is configured in Claude, yet requests without a valid secret still succeed.**
Claude attaches the secret to every request but performs no check on it. Verification is the server's job, on every request, and any request that fails must be refused. For an API key, read it from a request header and compare it with your stored copy. For OAuth, confirm that your identity provider (the service managing user accounts) issued the access token for this MCP server. The MCP Python SDK's authorization guide shows where that check goes.

**Someone who isn't an employee signed in through OAuth and used a staff-only tool.**
Many identity providers allow anyone to sign up, so a valid token alone doesn't prove employment. Your code decides what each person can see or change, and it must check for membership in a staff group.

**A tool forwards the user's access token to another API.**
Remove that forwarding. The token is only for your MCP server, and the MCP specification forbids passing it on. Give the server a separate secret, such as its own API key for that system.